The judge prompt in Claude Academy's Meridian example eval is the input sent to the LLM judge, a second model that decides whether an extracted answer is right. Meridian is a fictional engineering consultancy whose extraction prompt pulls a top risk out of monthly project reports. The judge prompt holds three things: the report, the answer that the tested model gave, and the rubric, meaning the written rules for correct and incorrect. Each sits in its own XML tags, which makes the judge less likely to mix them up.